A context window close to capacity is one possible reason that Claude Code responses seem less capable than expected. Starting over with `/clear` relieves this context pressure, and so does running `/compact` when you reach a natural stopping point. To find out whether the window is in fact nearly full, look at its usage with the `/context` command.